A classroom aide sits with students who stare at a melting-ice experiment and write nothing. He wants supports that get them moving without handing them the answer. Rule R3 in the science reference of the `k12-lesson-differentiation` skill, included with Claude for Teachers, lists three things below-level scaffolds must do.

First, they help students access and make sense of their observations, with structured observation prompts or annotated diagrams. Second, they carry students from observation to a data representation, using a guided data table or a partial model template that students populate. Third, they support construction of a CER, the claim-and-evidence explanation, with a sentence support. The same reference offers this one: "I claim ____. My evidence is ____. This supports my claim because ____."

The third requirement has a limit: the scaffold must not provide the explanation itself.